Which claude.ai Project Claude Code reports usage under can come from the organization's default, the `attributionProject` setting or the `/project` command. An environment variable overrides all three on Claude Code v2.1.305 or later: `CLAUDE_CODE_ATTRIBUTION_PROJECT`. It belongs in the launch environment and accepts the Project's UUID or ID. The conditions for sending it match those of the `attributionProject` setting. In Windows PowerShell, with a placeholder standing for the identifier:

```powershell
$env:CLAUDE_CODE_ATTRIBUTION_PROJECT = "<project UUID or ID>"
claude
```